A catering company's developer is writing a launch checklist for the Slack channels that each kitchen will use. One line reads "call the API so that Claude joins the channel", and a reviewer asks whether that is accurate.

It isn't. In the Claude Tag API, the beta that lets Claude Enterprise organizations configure Claude Tag (Claude as a teammate in Slack), setting up a channel does two things. It gives the channel an ID in the API, such as `slch_011CZkZmRt4vNq8sHbYw2KdX`, and it stores the settings that were sent. Setup doesn't add Claude to the channel in Slack.

The checklist needs two separate lines: one for setting up the channel through the API, and another for adding Claude to the channel in Slack. A successful setup response confirms only the first.